**Complete conversation history in Anthropic API requests**

The complete conversation history is every user message and every earlier reply from Claude, sent together in one Anthropic API request. It lets Claude interpret follow-ups that depend on context. If the history contains "Define quantum computing in one sentence", Claude's definition and then "Write another sentence", Claude understands the last message as a request to expand on the quantum computing definition it gave before.